Developers who want to call the Claude API from C# or other .NET code have an official SDK for the job. That SDK is built in layers: a large share of the code is produced by a generator from the API's OpenAPI spec, while helpers, adapters, credential handling and platform clients are written by hand and added over it. Its home is the GitHub repository anthropics/anthropic-sdk-csharp, whose CLAUDE.md file explains this arrangement to human and AI contributors.